**A fail-open record has no `event`. That means "prompt", same as on denials, correct?**

Not quite. On an `inference_hooks_request_failed_open` activity in the Compliance API feed (`GET /v1/compliance/activities`), which logs a request that proceeded without Inference hooks inspection, a missing `event` means the request's prompt or its tool calls. On `inference_hooks_request_denied`, by contrast, absence means only `"prompt"`. The fail-open activity sets `event` to `"file"` when an uploaded file went ahead without a verdict. To trace the request further, use `request_id`, Anthropic's identifier for the uninspected request. If a call to your Inference hooks endpoint was made for that request, the call carried the same value as `request_id`.